**A handbook and a spreadsheet in the same prompt**

An internal helper on the Claude API includes an entire handbook and a large inventory spreadsheet in its prompt, yet most questions touch little of either. The spreadsheet can become a file that the model queries in a sandbox, which is code execution. The handbook can sit behind a tool returning just the needed page or fields. Both moves count as making access efficient. An eval should confirm them, since added calls, added tokens or fetching turns are possible.